**Q: Any shortcuts in slack-gif-creator for backgrounds, text and stars, or is it raw PIL all the way?**

There are shortcuts. The `core.frame_composer` module in Anthropic's slack-gif-creator skill, from the anthropics/skills repository, holds five convenience functions for common needs when building frames of a Slack GIF. Two of them make backgrounds: `create_blank_frame` gives a solid color, and `create_gradient_background` gives a vertical gradient. The other three draw things, with `draw_circle` as a helper for circles, `draw_text` for simple text rendering, and `draw_star` for a 5-pointed star.

```python
from core.frame_composer import (
    create_blank_frame,         # Solid color background
    create_gradient_background,  # Vertical gradient
    draw_circle,                # Helper for circles
    draw_text,                  # Simple text rendering
    draw_star                   # 5-pointed star
)
```